**Keeping developers from changing the sandbox's `allowRead` list**

An organization that requires Bash sandboxing in Claude Code, where the operating system restricts Claude's shell commands, may want `filesystem.allowRead` to stay under administrator control instead of being changed through a developer's user settings or `--settings` flag. Managed settings offer a lock for exactly this key. Inside the `filesystem` object of `sandbox`, set `allowManagedReadPathsOnly` to `true`:

```json
{
  "sandbox": {
    "enabled": true,
    "filesystem": { "allowManagedReadPathsOnly": true }
  }
}
```